**Q: Self-hosted work items in a Managed Agents environment: which webhook covers them?**

None does. The self-hosted work items that belong to a Managed Agents environment emit no webhook events, so no subscription under Console, Manage, Webhooks will notify you about them.

The environment events that you can subscribe to describe the environment resource itself: `environment.created`, `environment.updated` (sent when at least one field changed), `environment.archived` and `environment.deleted`. Don't treat `environment.updated` as a proxy for work item activity, and don't design a handler that waits for an Anthropic POST about a work item, because that request will not be sent.